**My eval for a Claude summarizer just says the output should be "a good summary". Isn't that clear enough for a grader?**

No. Test your success criteria this way: imagine showing the same output to two independent domain experts, and ask whether they would agree on pass versus fail. If they would, the criteria are unambiguous. "Write a *good* summary" fails that test, because two reasonable experts can disagree about what good means. With criteria that leave such room, the scores reflect the grader's opinion as much as the model's capability, so a difference between two prompts or models tells you less than it appears to. Rework the case until both experts would reach the same verdict.